A consultant started the workshop on his desktop, copied the folder to his laptop, and ran setup again there. Now one of the machines has lost its connection to the event server.

This is a known case in Agent Battle, the Minecraft workshop on Claude Managed Agents in anthropics/cwc-workshops. The bot registers with a relay, its outbound link to the event server, using a key. According to the `/cwc-fix` command, when the `[relay]` lines in `/tmp/mc-bot.log` say `superseded by another registration`, setup was run on two machines with the same copied repo or key.

The fix is to delete the key file and restart on the machine he wants to use:

```bash
rm .relay-key && ./setup.sh --restart
```

That mints a fresh key on the current machine, so it no longer shares one with the other copy.